A skill, on the Claude Platform, is a folder of instructions, scripts, and templates. Claude loads a skill only when a task calls for it. Anthropic presents skills as a way to give an agent a team's expertise; one of its examples is a skill that encodes a team's filing procedure for a claims agent. Developers upload and version their own skills through the Skills API.